**List project attachments (Anthropic Compliance API)**

List project attachments is an endpoint in Anthropic's Compliance API. It is called with the HTTP method GET, and its path carries one placeholder, `project_id`, which identifies the project in question. The endpoint lists what is attached to that project, covering both files and documents.

```
GET /v1/compliance/apps/projects/{project_id}/attachments
```